An agent built on the Claude API sometimes has to pick up in a new session what it learned in an earlier one, even after its process has restarted. State held only inside a single conversation does not meet that need. Giving Claude a directory of files that it can write to and read back does. This file-based, cross-session persistence is what memory provides.